**`role` and `content` in local session messages**

Every message in a Compliance API local session transcript (Claude Enterprise, sessions on users' machines) has a `role` of `user` or `assistant` and a `content` array holding three kinds of block:

- `text`: `text`, `truncated`
- `tool_use`: `id`, `name`, `input`, `truncated`
- `tool_result`: `tool_use_id`, `name`, `is_error`, a `content` array of `text` entries, `truncated`

The `input` of a `tool_use` block is a JSON-encoded string rather than an object:

```json
{
  "type": "tool_use",
  "id": "toolu_01AbCdEfGhIjKlMnOpQrSt",
  "name": "Read",
  "input": "{\"file_path\":\"tests/auth_test.py\"}",
  "truncated": false
}
```